Categories, custom fields, lookup tables, project and object types, rules and search views in Mitratech TeamConnect all appear in the names of tools available to Claude. Custom fields have `get_custom_fields` and `get_custom_field_definitions`, and lookups have `list_lookup_tables` and `get_lookup_items`. The remaining tools in this group are `list_object_types`, `list_project_types`, `get_project_field_catalog`, `get_category_definition`, `get_search_view` and `get_rule`. All ten are part of the Mitratech Legal plugin in the Claude marketplace.